**No error, no status line**

Hana, a data analyst, starts Claude Code with `--safe-mode` to chase down an odd problem. The bar she configured has disappeared, `@` offers different file matches than usual, and nothing on screen explains it. She spends ten minutes hunting for a typo in her settings.

Her settings are fine. Starting with `--safe-mode` narrows `statusLine` (her custom status line) and `fileSuggestion` (her custom `@` suggestion command) to managed settings, the ones an organization deploys. Setting `allowManagedHooksOnly`, or having `disableAllHooks` resolve to `true` outside managed settings, does the same.

Once a key is narrowed, Claude Code skips the user's own value and gives no warning. If managed settings don't set `statusLine`, the status line is disabled. If they don't set `fileSuggestion`, `@` autocomplete falls back to the built-in file suggestion, which is what Hana saw.